While a Claude Managed Agents agent is still working on a task, you can observe its session without waiting for the reply. The `ant` CLI can emit the session's events to stdout one at a time as they come in. Supply the `id` that `ant beta:sessions create` returned and request the `jsonl` format from `ant beta:sessions:events stream`:

```bash
ant beta:sessions:events stream --session-id <session_id> --format jsonl
```